A consultant asks Claude to send instructions to a session on his office desktop and also tell him when that session finishes. Neither the instructions nor the heads-up go through.

The cause is a limit on idle notices in Claude Code, the one-time signal requested with the `SendMessage` tool's `notify_when_idle` input when a session goes idle or exits (v2.1.236 or later in both sessions). Only the Claude in your main conversation may subscribe, and the target must be one of your sessions on this machine. A request aimed at anything else, for example an agent team teammate, a subagent, or a session beyond this machine, makes Claude Code refuse the entire call, and any message attached to it is refused too. He can ask Claude to send the instructions without the notice request.